**How to limit autonomous Claude Code work in a Claude Enterprise organization**

Dynamic workflows let Claude Code run large engineering tasks, such as migrations and audits, from start to finish in a single session. They are on for the whole Enterprise organization by default. One run can last for hours and consume more tokens than a typical session, so decide which roles should have them.

**Restrict one group.** Members whose role is set to "Custom" get the Claude Code dynamic workflows capability additively, meaning that one of their roles must grant it before they can use it. Leave it off in that group's role.

**Disable workflows for everyone.** There are two ways to do this:

1. An owner opens Organization settings > Claude Code and toggles Workflows off.
2. Add this setting to your managed settings in `managed-settings.json`:

```json
{
  "disableWorkflows": true
}
```

**Restrict routines.** A different capability, Scheduled tasks (formerly called Routines), lets members create scheduled and webhook-triggered routines that run Claude Code autonomously in the cloud. Turn it off in the role if a group shouldn't set these up. Check the side effects first, because the switch reaches beyond Claude Code. Turning it off also turns off scheduled tasks for Cowork in the cloud and scheduled routines in the new unified Claude experience, which combines chat and Cowork.